If an eval of a Claude-powered app dies at case 80 of 100, the results already produced should still be on disk. A runner that postpones output until the last case is done would have saved nothing by then. Avoiding that loss is the reason the runner writes each result row as its case completes, not in one batch at the end.